A junior technician is asked to run an unfamiliar script on a partner's laptop to copy out his Claude conversations from Office. She is afraid of breaking or erasing something.

The export scripts of the claude-for-msft-365-install plugin, from Anthropic's anthropics/financial-services repository, are read only. They read Office's storage and write only to the folder the user names. They never modify, move or delete anything in Office. She can look before she copies, because with no arguments the scripts just print what they found:

```bash
./scripts/export-addin-data.sh                       # macOS: list
```
```powershell
.\scripts\export-addin-data.ps1                      # Windows: list
```

To write an export, she names a folder with `--out` on macOS or `-Out` on Windows. That folder will contain sign-in credentials and connector tokens, so she treats it as a secret.